Keeping variable bindings alive from one Claude API request to the next requires reusing the code execution container by passing its ID back, together with programmatic tool calling, where sandboxed code calls the request's other tools. The code execution tool version that introduces this persistence is `code_execution_20260120`, and later versions have it as well. Claude Haiku 4.5 is the exception: both features are unavailable on that model, where the newer versions act like `code_execution_20250825`.